Access Transparency neither opens nor closes any path for Anthropic personnel to reach customer content. Its job is to record: when an Anthropic employee views covered content, an `anthropic_access` activity is written to the organization's Compliance API Activity Feed. Because the feature does not grant access and does not restrict it, what Anthropic can access after enablement is identical to what it could access before.